Lighthouse, Carta Healthcare's platform for extracting clinical registry answers from medical records, is built around Claude's ability to understand natural language, so clinical experts can improve it directly. Anthropic's case study says that when abstractors notice an issue, the team adjusts prompts rather than rewriting code, and those changes can be tested in production the same day. The pipeline's extraction phase used Claude Haiku 3.5 and Claude Sonnet 4. The arrangement keeps the people who understand clinical nuance in control of how the system behaves.